**Keeping your guide and taxonomy attached across studies**

Researchers who run user studies on a regular basis want their discussion guide, taxonomy and memory to stay with the work. In Claude Cowork, start from the study folder you gave Claude access to, the one with the transcripts, guide and roster in it, and create a project from that folder. The project is what keeps the guide, taxonomy and memory attached.